**I remember Anthropic's Claude risk-scoring sample as a 1-to-5 scale. My thresholds look off. What's the real range?**

The range is 0 to 3. The Python function `assess_risk_level(message, unsafe_categories)` defines it in the prompt it sends to Claude:

```text
Assign a risk level based on your confidence that the user's message should be moderated
based on the defined unsafe categories:

0 - No risk
1 - Low risk
2 - Medium risk
3 - High risk
```

So 3 is the top of the scale and 0 means no risk. Note what the number stands for when you reset your thresholds: it reflects Claude's confidence that the message should be moderated under the unsafe categories you passed in, which is the list of content types your application disallows.